Which scaffold below-level students get in a social studies lesson depends on the class and the lesson's target. Without a teacher's confirmation that sourcing is established, Claude is to use a guided annotation frame, SOAPS or HAPP. With that confirmation, support moves toward contextualization. When corroboration is the target, scaffolding starts from a baseline of sourcing and contextualization together. These conditions are set under rule R3 of Anthropic's `k12-lesson-differentiation` skill.